The Smart Embed Event Contract, kept in the phone skill of the partner-built Zoom plugin for Claude, has a resilience rule for event types that an integration does not recognize: "Route unknown event types into structured logs, not hard failures." An unrecognized Zoom Smart Embed event type is recorded in the logs instead of breaking the handler that received it.